Kenji is building search over a museum's catalog for a Claude assistant. He turns both the catalog entries and visitors' questions into vectors with one identical call, and he has started gluing labels onto the text so the two kinds stay distinguishable.

Those vectors are embeddings, and an argument already exists for this purpose. The Claude Cookbook's retrieval augmented generation (RAG) guide, published July 2, 2024, builds its system on embeddings from Voyage AI. According to its recorded evaluation, the `input_type` argument specifies the type of input text being embedded and takes one of two values: `"query"` or `"document"`.

In Kenji's case, a catalog entry stored in his vector database gets `input_type` set to `"document"`, and a visitor's question used to search those entries gets `input_type` set to `"query"`.